**Q: Covered-model data: always gone after 30 days?**

Almost always. Prompts and outputs that Anthropic retains under its covered-model policy, which applies to Mythos-class models and future models with similar capabilities that Anthropic designates, are deleted automatically once 30 days have passed.

Two exceptions exist, and Anthropic describes them as rare. The first is data that has been flagged by Anthropic's automated trust and safety systems. The second is data that Anthropic is legally required to keep. In either of those cases, the automatic deletion at 30 days does not apply.